Optimistic concurrency control is an in-scope item in the charter of the Model Context Protocol (MCP) Filesystems Working Group. The group plans to specify two behaviors for MCP Resources. The first is how two writers avoid a lost update. The second is how a client creates a resource under a create-if-absent precondition, so that creation is conditional on the resource not existing yet. Both are planned for the group's Extensions Track SEPs (MCP proposals).